**Q: I just joined a company that uses Claude Enterprise. Where do I find out whom to ask when I need access to a feature?**

Go to Settings > Account and look for "Your organization's help contact." It lists an email address, along with the name of a person or team if one was added. That's your internal help contact, the one to write to about access, seats, and features your organization manages.

Primary Owners and Owners can set this contact on Claude Team and Enterprise plans. If yours haven't, your Primary Owner's name and email are shown instead. Don't look for it in the Claude mobile apps, because the contact doesn't appear there.